A research assistant in a biology lab has cloned Anthropic's claude-quickstarts repository and wants the docker-memory demo up and waiting for work before lunch. The one-time setup, run from the demo's directory, looks like this:

```sh
ant apply .
cp .env.example .env
# set ANTHROPIC_ENVIRONMENT_KEY= in .env
./start.sh
```

`ant apply .` creates the memory store, the self-hosted environment and the agent, and records their IDs in `claude-lock.json`. After copying `.env.example` to `.env`, she mints a key for that environment in the Console (Environments, then the environment, then Keys) and sets it as `ANTHROPIC_ENVIRONMENT_KEY` in `.env`. That key is what lets her machine claim work. Finally, `./start.sh` builds the Docker image and polls the environment for sessions, so she leaves it running.